"Write a haiku" becomes a streamed Claude API request in C# in a few steps. The prompt goes into the `Content` of a `UserMessageParam`, that message goes into `Messages`, and the model `claude-opus-5-6` and a `MaxTokens` of 64000 are set beside it.

```csharp
using Anthropic;
using Anthropic.Helpers;
using Anthropic.Models.Messages;

var parameters = new MessageCreateParams
{
    Model = "claude-opus-5-6",
    MaxTokens = 64000,
    Messages = [new UserMessageParam { Content = "Write a haiku" }]
};

Message message = await client.Messages.CreateStreaming(parameters).Aggregate();
```

The SDK type holding these values is `MessageCreateParams`, and `CreateStreaming` on `client.Messages` receives it.